**I've searched our code and nothing deliberately rewrites history, but Opus 5.5 still loses its earlier thinking. What am I missing?**

Look for indirect edits. Opus 5.5 has preserved thinking, so the Claude API compares the conversation you send with the record in each `thinking` block's `signature`, and what counts is whether the sent content changed. One example is a per-turn reminder: you inject it into one request, then strip it before the next, so the earlier turn now differs from what produced the block. Another is a lossy round trip, where messages are converted into your app's own message types and back and lose something along the way. Both lose the later reasoning (`drop_block`) or fail the request (`error`).